**Several rows with no identity in a Claude API cost report**

A report grouped by identity can hold more than one row whose identity is null, because the server gives every distinct identity it cannot render a separate row. Null also shows up for usage that has no attributable identity, and for user and federated-identity usage viewed by a member whose visibility is limited to some workspaces. A request that leaves `actor` out of `group_by[]` gets no identity at all. The field behaving this way is `group.actor` in Get Cost By Dimension (`GET /v1/organizations/analytics/cost`, in beta).